**Writing a lint rule for our tool definitions. What should it reject as a name for a new custom tool in Claude Managed Agents?**

Have it flag three kinds of names, since Claude Managed Agents (beta) answers a request that uses any of them with a 400 error:

- a name beginning with `mcp__`
- a name beginning with `ant__`
- a name identical to a built-in agent tool: `bash`, `read`, `write`, `edit`, `glob`, `grep`, `web_fetch` or `web_search`

So `mcp__tickets`, `ant__report` and `grep` should all fail your check, while `db_query` and `get_weather` pass. The rule concerns new custom tools, the ones your application defines and runs. An agent might still carry an existing tool that starts with `ant__`, and that tool must be renamed or removed in the agent's next update.